Cold emails have not worked for a business development manager who wants a meeting with the founders of a particular startup. He suspects that someone on his own team already knows one of them, but he has no easy way to check.

Specter's listing describes a feature for this in its plugin for Claude, which is a tool for researching companies, founders and investors. The feature is called network tracking. In Specter's words, users can "See your team's connections to the people behind a business and find warm introduction paths through network tracking." The manager would ask in plain English, within his Claude conversation, how his team is connected to the startup's people. If a colleague turns out to have a link, that connection is the warm introduction path he can pursue.